Programs that parse Claude's replies handle bare JSON more easily than JSON preceded by introductory text. For Claude 3-era models, the evaluation output of the Claude Cookbook's retrieval augmented generation (RAG) guide from July 2, 2024 records a way to get concise JSON with no preamble: begin the response for Claude with the `{` character. The technique of writing the first part of the response in this way is called prefilling.